Forty known bugs sit planted in a thermostat maker's firmware test set. Its automated reviewer, tuned months ago for an earlier Claude model, is scored on how many it reports. After a switch to Claude Opus 4.8 the count falls, and the firmware lead considers rolling back.

A rollback would likely target the wrong cause. Claude Opus 4.8 is meaningfully better at finding bugs than prior models. In internal evals it shows higher recall (the share of real bugs reported) as well as higher precision (the share of reports that are real bugs). A code-review harness, meaning the prompts and pipeline around the model, can still show lower recall at first if it was tuned for an earlier model. That dip is likely a harness effect and not a capability regression. The lead should check the review prompt for wording like "be conservative" before changing models.